**How was Python's `%r` formatting supposed to be handled across files after the code-migration-kit's first toml run?**

Through one shared helper. Translation A, the rulebook-driven TypeScript port of toml 0.10.2's encoder, had written `_repr` to emulate Python's `%r`. Amendment 10 of the run1-toml difference report in Anthropic's code-migration-kit-with-claude-code repository proposed canonizing that `_repr` as a shared, test-vectored helper consisting of quote-selection rules and an escape table. Its fixture set would be the control-character vectors that the report had verified. The stated aim was that fan-out files would not re-derive CPython repr semantics independently.